**Old code calls `getNextPage()` and checks whether the result is empty to stop looping. I can just rename it to `nextPage()` in the newer Anthropic Java SDK, right?**

A rename alone is not enough. Anthropic Java SDK 2.0.0 (2025-05-22) replaced `getNextPage` with `nextPage()` and `getNextPageParams` with `nextPageParams()`, and both new methods return non-optional types. There is no empty result to test: they throw if it's impossible to get another page. Call `hasNextPage()` first, as below, where `page` is the page object you already hold:

```java
if (page.hasNextPage()) {
    var next = page.nextPage();
}
```

Guard `nextPageParams()` with the same `hasNextPage()` check.